One environment setting can supply the same Amazon Bedrock bearer token, an alternative to AWS credentials, to both an Anthropic SDK application and the `ant` CLI as they call Claude on the `bedrock-runtime` endpoint. The SDK sees it while resolving credentials from the environment. Passing the token to an SDK client in code is the other option, as in Python:

```python
client = AnthropicBedrock(api_key="your-bearer-token", aws_region="us-west-2")
```

For the environment route, the variable to set is `AWS_BEARER_TOKEN_BEDROCK`.